**Checking that there is JSON to decode in a Claude PHP response**

Before parsing a structured outputs reply, a PHP job can confirm that the message actually holds the block carrying the JSON. The search and the failure case fit in one statement: look through `$message->content` for an instance of the Claude PHP SDK's `\Anthropic\Messages\TextBlock`, and raise an error if nothing matches. `array_find()` does the search, and `?? throw new \RuntimeException(...)` handles the miss.

```php
$isText = static fn ($block): bool => $block instanceof \Anthropic\Messages\TextBlock;

$textBlock = array_find($message->content, $isText)
    ?? throw new \RuntimeException('Expected a text block in the response.');
$contact = json_decode($textBlock->text, associative: true);
```